**One of our services has a debug endpoint that echoes request headers back. Does that matter if its key is stored as a Claude Tag Bundle credential?**

It matters. Claude Tag protects the secret in two ways: it doesn't give the secret to Claude, and no response from the Claude Tag API (beta, Claude Enterprise organizations only) contains it. Neither protection covers what your own service sends back.

Claude reads the responses of the services that it calls, so it sees the secret whenever a service repeats it. An endpoint that echoes request headers is that case. If Claude calls it with the Bundle's credential and the response includes the key, Claude reads the key along with the rest of the response.